**My hand-written Claude API loop works great in testing: it runs tools while `stop_reason` is `tool_use` and exits otherwise. Can I ship it?**

Two additions come first. The first is handling the other stop reasons, the values in `stop_reason` that say why a response ended. A Python loop with this exit treats all of them alike:

```python
if response.stop_reason != "tool_use":
    break
```

A response that stopped on `max_tokens` leaves through the same `break` as any other, so your code should check for such cases and deal with them.

The second is a limit on the number of requests in a turn. One assistant turn can span several requests, and a `while True` loop like this keeps sending them for as long as Claude calls tools.